Managed Agents include web fetch in the agent toolset with the tool on by default, although `max_uses`, `citations` and `cache_control` are not available for it there. The Messages API works the other way: the tool that retrieves webpages and PDFs is enabled by adding a `web_fetch` entry to the request's `tools`. With the Python SDK, the argument to `client.messages.create` looks like this:

```python
tools=[{"type": "web_fetch_20260318", "name": "web_fetch"}]
```